The Owner of a construction firm's Claude Enterprise organization is about to set up labels that match the firm's charge codes. Before choosing the wording, he asks who will be able to read them: only administrators, only the team on each job, or the whole company?

With Project tags, the answer is the whole organization. Project tags is the feature for eligible Claude Enterprise organizations that lets people mark projects, chats, and sessions with codes they already use. Anthropic states that everyone in the organization can see tag names and values.

So when he selects Create tag in Organization settings > Organization > Tags, he should expect any colleague in the organization to be able to read both the name of a tag and its values, and he can pick his wording with that audience in mind.